**What Claude Tag knows in a channel**

Claude Tag draws what Claude knows from the channel it has been added to. Three things supply that knowledge: the channel's history, the instructions and memory saved in the channel, and the tools connected to it. A team that keeps one kind of work in a channel, and connects the tools that fit that work, lets Claude learn the job well. Claude then acts as a specialist for that channel.